Coverage of argument forwarding is easy to lose when upgrading the `anthropic` Python SDK from 0.x to 1.x. A project that wraps `client.messages.create()` may have verified its wrapper only by asserting that `temperature`, `top_p` or `top_k` reached the Claude API request, and 1.x raises `TypeError` for those arguments. Rewriting the assertion is better than removing the test. Any parameter that survived the upgrade serves the purpose, including `max_tokens`, `service_tier`, `metadata` and `stop_sequences`.